A vendor manager keeps learning about renewals when the supplier's account executive emails to book a call, which leaves him days to prepare. Calendar reminders have not helped, since he still has to write each brief.

A scheduled task in Claude Cowork does the preparation ahead of time. He either types /schedule in the prompt or opens Scheduled in the Cowork sidebar. For renewals, the prompt is:

```
/schedule Every Monday at 9am, check the contracts spreadsheet for any vendor renewing in the next 60 days, run /vendor-review against that vendor's folder, and write the brief to Procurement/<vendor>-renewal-<year>/.
```

The task runs weekly. It finds vendors renewing within 60 days, runs /vendor-review (the Operations plugin's vendor evaluation skill, which he has customized) on each, and writes the redline and brief to that vendor's folder, so a brief exists 60 days out.